The Harness MCP Server, a plugin in the Claude marketplace, gives MCP-compatible clients access to workflows on the Harness platform. It exposes that access in three forms, which its listing describes as "consolidated tools, resources, and prompts." The clients it serves are defined by their compatibility with MCP, and the listing frames the access in terms of those clients generally.